Storing just the reply text loses something once the Claude API is summarizing earlier context through its beta compaction feature, offered on Opus 4.6+, Sonnet 4.6+ and Fable / Mythos 5/5.1/5.2. Compare the two Python approaches:

```python
# Loses non-text blocks
text = next(block.text for block in response.content if block.type == "text")
messages.append({"role": "assistant", "content": text})

# Keeps every block
messages.append({"role": "assistant", "content": response.content})
```

Only the second preserves the `compaction` block, which later requests are required to include.